# Decision Guide: Choosing an Approach in webapp-testing

Anthropic's webapp-testing skill, published in the anthropics/skills GitHub repository, gives Claude a decision tree for testing local web applications with Playwright scripts. The tree asks two questions, and its aim is to obtain selectors, the expressions that a script uses to locate elements on a page.

**First question: is the target static HTML?**

If it is, Claude reads the HTML file directly to identify selectors and then writes a Playwright script that uses them. When reading the file fails or gives incomplete results, the page is treated as a dynamic web app, and the second question applies. A dynamic web app goes straight to the second question.

**Second question: is the app's server already running?**

If it is not, the first move is to display the usage of the skill's server helper:

```bash
python scripts/with_server.py --help
```

Claude then uses that helper together with a simplified Playwright script.

If the server is already up, the tree calls for the pattern named reconnaissance-then-action, which has four steps:

1. Navigate to the page and wait for `networkidle`.
2. Take a screenshot or inspect the DOM, the page's rendered document structure.
3. Identify selectors from the rendered state.
4. Execute actions with the selectors discovered.

**A warning for dynamic apps**

The order of steps 1 and 2 matters. The skill names one common pitfall, which is inspecting the DOM of a dynamic app too early. A script should call `page.wait_for_load_state('networkidle')` before any inspection, so that the app's JavaScript has executed.